Workspace User and Workspace Billing are two Claude Platform workspace roles that can't send Messages requests. A personal Developer API key acts with its owner's roles, so the limit carries over to the key. When `anthropic-workspace-id` names a workspace where the owner's role doesn't allow the request, the Claude API answers with a 403 `permission_error`. Its message reads, for example, `The account linked to this API key does not have permission for this endpoint.`